Writing evaluations does not finish the job of testing an Agent Skill, a set of instructions and files that Claude reads on demand. The author should also put the Skill to work on the kinds of requests it is meant for, and, if feedback from a team applies to the situation, fold that feedback into the Skill. In the testing part of Anthropic's pre-sharing checklist, these two steps appear as "Tested with real usage scenarios" and "Team feedback incorporated (if applicable)."